Homeowners who use a solar installer's chat agent keep closing the window. The agent runs on the Claude API, and its shade analysis of a roof takes five minutes, during which nothing appears on screen.

This is the problem that async tools address. They're meant for custom tools that take minutes. Instead of leaving Claude's call unanswered until the analysis ends, the application replies to it right away with a running result, a `tool_result` marked `"status": "running"`. When the analysis is done, the application sends the output as a late result, a further `tool_result` for the same call.

The installer needs a model that supports async tools, a tool loop of its own, and the wait tool declared in `tools`. Some Claude API features have limits with async tools or aren't available with them, so the developer should check each feature that the agent already uses.